To bring back someone whose account was deactivated in a Claude government organization, first make their card visible on the **Users** page of the organization admin portal by opening **Filters** and turning on **Show deactivated**. The card's **…** menu then offers **Reactivate**. Expect the role to survive and the seat tier to be gone. Since the seat tier governs model access and usage limits, use the **Seat tier** dropdown to give the person one again. Users whose menu shows **Managed by your identity provider** are reactivated in the directory, not in the portal.